**Labels on `/code-review` findings**

The findings that Claude Code's `/code-review` command reports got new labeling in version 2.1.347, released December 14, 2026. Findings about security, and findings that concern your `REVIEW.md` file, began to carry a label. The same release dropped the "Important" label entirely, because any finding without a label counts as important.